**Picking a thinking level for a Claude Sonnet 5.5 workload**

When speed and price outweigh reasoning depth in a Claude API application built on Claude Sonnet 5.5, step down to `"medium"` or `"low"`. For the most difficult problems, move up to `"xhigh"` or `"max"`. Before adjusting in either direction, begin with `"high"`, which applies by default. These five values belong to the effort setting for extended thinking, Claude's reasoning ahead of its final response. A latency-sensitive call in the Python SDK would include this argument:

```python
output_config={"effort": "low"}
```